The `max_tokens` parameter has to leave room for the conversation summary when compaction (in beta) runs on Claude Opus 5.6. Set it to at least 16,000. At `xhigh` or `max` effort, where effort is the main control for how much the model thinks, set it to at least 64,000 and stream the response. The Java and PHP SDKs spell the parameter `maxTokens`, and the C# and Go SDKs spell it `MaxTokens`.